# Pre-Release Checklist: Streaming Chat on the Claude API in Python

Check a streaming handler against the list below before shipping it. The sample uses the latest Anthropic Python SDK and `claude-opus-5-6`.

```python
import anthropic

client = anthropic.Anthropic()

try:
    with client.messages.stream(
        model="claude-opus-5-6",
        max_tokens=1024,
        messages=[{"role": "user", "content": "Tell me a short story."}],
    ) as stream:
        for text in stream.text_stream:
            print(text, end="", flush=True)
except anthropic.APIStatusError as e:
    if e.type == "overloaded_error":
        print("\nOverloaded:", e.api_message)
    else:
        raise
```

1. **Does the `try` cover both the `with` statement and the loop?** An error event, which is an error sent inside a stream that has already started, must land in the same handler.
2. **Is the decision made on `e.type`?** That attribute holds `error.type`. An error event's HTTP status is the stream's 200 or is missing, so branches for one status or one error code's class miss it.
3. **Are unhandled types re-raised?** The `else: raise` passes them on.
4. **Are the other fields read correctly?** `APIStatusError` also has `status_code` (HTTP status), `api_message` (`error.message`), `request_id`, and, when present, `error_code` (`error.details.error_code`) and `details` (`error.details`).
5. **Is failure before the stream considered?** In that case the SDK raises its ordinary errors by code, status or connection failure. The sample has no `anthropic.APIConnectionError` branch, so add one if the app should handle an error with no response.
6. **Is a mid-stream disconnect considered?** No error event is sent when the connection drops, and `anthropic.APIConnectionError` might not catch the error. Look up what does among the SDK error types.